Farmers text their grain co-op to book deliveries, and an agent files each one through a custom `book_delivery` function whose input nests a farm object and a truck object. The agent also has an MCP toolset. On Claude Sonnet 4.5 the booking call was forced, which Claude Sonnet 5.6 rejects, and the developer wants the arguments to follow the declared shape.

Strict tool use fits here. Alongside `tool_choice: {"type": "auto"}`, mark `book_delivery` with `strict: true`. Add `additionalProperties: false` to every object in its schema, including the nested farm and truck objects. Strict tool use supports only a subset of JSON Schema, so update the tool's schema keywords, and update the response handling too.

Apply `strict: true` only to tools that need it. The MCP, computer use and browser use toolsets don't accept the setting, so the co-op's MCP toolset stays unmarked.